# Troubleshooting Claude Code's corporate launcher

These entries assume that `CLAUDE_CODE_PROCESS_WRAPPER` (Claude Code v2.1.208 or later) points at a launcher, the script Claude Code runs in front of the processes it starts from its own binary.

## `claude bg-pty-host` and `claude bg-spare` vanished from `ps`

**Cause:** The launcher's `exec` rebuilds the argument list, so `ps` and Activity Monitor lose those labels for the background helpers.
**Action:** None. Nothing is being hidden, and the helpers are otherwise the same. Claude Code recognizes its processes by binary path and never relies on the display name.

## Windows machines work normally but never call the launcher

**Cause:** The launcher contract relies on `exec`, which Windows lacks, so Claude Code ignores the variable there. Every process runs unwrapped, and a debug log warning is the sole sign.
**Action:** If your policy includes Windows, record those machines as unwrapped in the rollout plan. The variable doesn't satisfy the policy on them.

## A session typed into a terminal skips the launcher

**Cause:** A session you start yourself runs however you invoked it.
**Action:** Place a script called `claude` in a directory that comes earlier on `PATH`, and have it run the launcher with the real binary. Leave the managed symlink alone. The background service and its sessions do no `PATH` lookup, so they won't pass through both launchers.

## The background service started through two launchers, and `/doctor` complains

**Cause:** The `~/.local/bin/claude` symlink was replaced with a launcher earlier. The first wrapped session then starts the service through both at once, and the installation counts as externally managed. Auto-update leaves the file as it is, and old-version cleanup stays off until the installer manages that path again.
**Action:** Put the original symlink back, in the same change that sets the variable.